An exact timestamp match between an API response and a bucket file for the same Safety Case isn't something to expect. The beta Safety Cases API, in Anthropic's Compliance API, reports times with fractional seconds, and a Safety Case file uses whole seconds. The file may also show a slightly earlier creation time. When a Safety Notice (Anthropic's message) names the case, the API's update time moves, whereas the file's moves only when Anthropic writes that file. These differences affect `created_at` and `updated_at`.